Ninety percent of his work was happening in Claude Cowork as of June 3, 2026, according to a marketer who had earlier relied on Claude Code for non-technical jobs. His reason for starting there was that Claude Cowork had yet to exist and his tasks were long and multi-step. He reported that one week took him from not knowing what a terminal was to Claude Code workflows finishing 30-minute tasks in 30 seconds. The marketer is Austin Lau, who leads growth marketing at Anthropic.